A florist's ordering assistant has an agent that asks the shop's backend to book delivery slots. After a dropped connection, one customer ends up with two bookings: the backend replayed the session's past events and executed every request it found there.

When a client reconnects to a Claude Managed Agents session, it reads the full history, in the TypeScript SDK with `client.beta.sessions.events.list(session.id)`. That history includes tool calls, the agent's requests to run a tool, from before the drop. Each one needs sorting before anything runs.

Don't start a call that already has a result in the history. Don't start a call that the client's own record shows it started, even if no result is there yet. Answer the calls that remain. For the florist, this means keeping a record of each booking call as it begins and consulting that record on reconnect.